**A `SessionError` arm without `break` (Claude Managed Agents, Rust SDK)**

`SessionError` is a stream event to log and move past. In a Rust event loop for Claude Managed Agents (beta), its match arm prints `event.error` and contains no `break`. If the session gives up, an idle or terminated event comes afterwards, and those events are where the loop ends.

```rust
use anthropic::types::beta::sessions::events::BetaManagedAgentsStreamSessionEvents as Event;

match event {
    Event::SessionError(event) => eprintln!("Session error: {:?}", event.error),
    Event::SessionStatusTerminated(_) => break,
    // The idle arm, with its stop_reason test, goes here.
    _ => {}
}
```